Designers who often write production-ready feature code and pass it straight to developers for merging are Anthropic's example of AI use moving past research teams. The same case study, "Frontier intelligence a trading firm can trust," says agents are being brought deeper into research as their results grow more reliable. Both developments are reported at Jane Street, the global trading firm.